**Tools to gather when the gateway decrypts traffic**

A platform engineer at a university is connecting a course-catalog MCP server to Claude Enterprise through an MCP tunnel. The campus gateway opens encrypted connections and presents certificates of its own, and he wants a complete shopping list before booking a maintenance window.

That gateway is a forward proxy that intercepts TLS. An MCP tunnel image whose connections are inspected must trust the forward proxy's certificate authority (CA), so the engineer builds images with that CA added. Building them requires five things:

1. Docker.
2. cosign 3 or later.
3. A container registry.
4. A chosen certificate option for the tunnel.
5. The network team's copy of the forward proxy's root CA certificate.

The last item comes from another team, so the engineer files that request first. These five prerequisites apply only when building images for TLS interception.